**Q:** When I move a project from the Claude Science desktop app into Claude, does everything come along? I'm mostly thinking about my chats and my remote compute connection.

**A:** Projects from the standalone Claude Science app come to Claude with their chats and files. Project memory can come as well, unless your organization has HIPAA compliance enabled.

Your remote compute connection is different. Some connections have to be set up again in Claude, and remote compute is among them, so plan to reconnect it in Claude Science (beta) after the move. Your admin may need to allow remote compute before you can do that. On Team and Enterprise, the admin may also need to turn on Claude Science or allow adding app work.